# The three kinds of billing documents on Claude Pro, Max, and Ultra plans

Who bills a Claude subscriber depends on where the plan was bought. Anthropic issues invoices only for Pro, Max, and Ultra plans purchased on the web. A subscription started in Claude for iOS or Claude for Android is billed directly by the Apple App Store or Google Play, and its receipts are kept in the subscriber's app store account. A web subscriber can receive three kinds of documents from Anthropic.

**Subscription invoices** mark each renewal of the plan. A monthly plan produces one every month, and an annual plan produces one a year. Renewal is automatic and continues until the subscriber cancels.

**Plan change invoices** follow an upgrade made partway through a billing cycle. The upgrade resets the cycle, and the invoice arrives immediately instead of waiting for the next renewal. It charges one full cycle of the new plan, minus a prorated amount for the value still left in the old plan. Someone moving from Pro to Max, for example, pays for a full month of Max less the unused value of the current Pro cycle. The renewal invoice after that is for the full price.

**Usage credit receipts** apply to subscribers who have enabled usage credits. Each purchase of usage credits is charged apart from the subscription and gets a receipt of its own. That covers usage bundles the subscriber buys and purchases that auto-reload makes automatically. A month with both a renewal and a usage credit purchase therefore brings two receipts, one for the plan and one for the credits.